**It looks as though the Anthropic SDK isn't even trying to exchange my identity token. What would stop it?**

Two environment problems keep the SDK from starting a Workload Identity Federation exchange. If it reports missing credentials, no profile is active and one of `ANTHROPIC_FEDERATION_RULE_ID`, `ANTHROPIC_ORGANIZATION_ID` or `ANTHROPIC_IDENTITY_TOKEN[_FILE]` (either the literal token or the file variant) is unset; set all three, or configure a profile. If it authenticates with a key instead, `ANTHROPIC_API_KEY` or `ANTHROPIC_AUTH_TOKEN` is set and wins precedence over federation. Remove whichever one is present:

```bash
unset ANTHROPIC_API_KEY
unset ANTHROPIC_AUTH_TOKEN
```